**Futures tools in the CoinDesk Data & Indices Connector**

The CoinDesk Data & Indices Connector for Claude, which provides real-time and historical digital asset market data, has nine futures tools, more than it has for any other market. Every name starts with `fetch_futures_`. Two of the names contain `oi` and two contain `fr`, each in a `tick` form and an `ohlcv` form. The Claude marketplace listing shows:

```
fetch_futures_instruments
fetch_futures_tick
fetch_futures_ohlcv
fetch_futures_oi_tick
fetch_futures_oi_ohlcv
fetch_futures_fr_tick
fetch_futures_fr_ohlcv
fetch_futures_orderbook
fetch_futures_trades
```